Extra instructions for Claude have to wait while a server tool such as web search is pending in the Claude Messages API. Adding them after the `tool_result` blocks would end the turn early and produce a 400 `invalid_request_error`. Hold the input, keep sending continuation requests, and deliver it as a new user message in the existing `messages` list once `stop_reason` is something other than `tool_use` or `pause_turn`.